**Where in `messages` does the Claude Cookbook latency recipe put the elapsed-time line, and should I strip out the old ones?**

Leave them in. In "Multi-agent teams under latency pressure and budgets", earlier clock lines stay in the history so an agent can see how long each of its own steps took. The Python function `stamp_elapsed(messages, clock)` edits only `messages[-1]`:

```python
line = clock.note()
last = messages[-1]
content = last["content"]
if isinstance(content, str):
    last["content"] = [{"type": "text", "text": content}, {"type": "text", "text": line}]
elif content and content[-1].get("type") == "tool_result":
    content[-1]["content"] += f"\n\n{line}"
else:
    content.append({"type": "text", "text": line})
```

A string task prompt becomes two text blocks, the prompt and then the clock line. A trailing `tool_result` block has the line added to its content after a blank line. Any other content gets a new text block.